**Q: I facilitate a lot of team sessions in Miro, and a colleague told me Claude's Miro connector is aimed at people running workshops and planning meetings. Is that right?**

Yes. The Miro connector's listing on the claude.com marketplace pitches it for three kinds of sessions: workshops, sprint planning and product strategy sessions. In the listing's words, the aim is to "Run sharper workshops, sprint planning, and product strategy sessions" using content that Claude generates. That content covers layouts, frames, sticky notes, images, docs, diagrams and tables. The listing ends this list with "and more", so those seven types are not presented as the full set.